**I'm new to the Claude Agent SDK. I assumed a stream only stops early when the network fails. Is that the only case I need to handle?**

No. The causes of a cut-off stream, meaning one that ends partway through a message, include these three:

- An interrupted turn.
- A dropped connection.
- A fallback to a non-streaming request.

So a network failure is only one of the cases. All three matter when you render output from stream events with partial messages enabled (`include_partial_messages` in Python, `includePartialMessages` in TypeScript). From Claude Code v2.1.290, the cut message's `message_stop` event still arrives before the turn ends. The cause affects `message_delta`: it arrives when you interrupt the turn, but it can be missing after a dropped connection or a fallback to non-streaming.